**Actions that keep Claude Code's prompt cache**

The cache-keeping actions in Claude Code either append to the end of the conversation or leave the request untouched. They are:

- editing files in your repository
- editing CLAUDE.md mid-session
- switching between the Manual and accept edits permission modes
- changing output style
- invoking skills and commands
- running `/recap`
- rewinding the conversation
- spawning a subagent

One exception concerns skills and commands: one whose `model` value applies can be a model switch for that turn, and a model switch causes an uncached turn.